**Q: How do I log a failed scheduled review without swallowing the error? Python Claude Agent SDK.**

Catch `ResultError`, print one line, and re-raise. The Claude Cookbook's scheduled repository reviewer recipe wraps each `run_review` call, its runner for one review pass, in a `try` with this handler:

```python
except ResultError as exc:
    cost = (exc.data or {}).get("total_cost_usd")
    cost_str = f"{cost:.4f}" if isinstance(cost, (int, float)) else "n/a"
    print(
        f"REVIEW-CYCLE-INCOMPLETE stage=run-1 subtype={exc.subtype} "
        f"reason={exc.terminal_reason} cost_usd={cost_str}"
    )
    raise
```

The line records the stage, `exc.subtype`, `exc.terminal_reason` and the cost. The `raise` stops the run on the failure instead of letting it continue to a success line. `ResultError` covers terminal error results such as exceeding `max_turns` or `max_budget_usd`. A CLI process killed mid-run or a connection that never opens raises a different exception type, which escapes this catch, so no failure line prints.